The running result is the block that turns a custom tool call into an async one on the Messages API. The application places it in the `user` message that directly follows Claude's call, with the call's ID, a short description of the state, and `status` set to `"running"`:

```json
{ "role": "user", "content": [
  { "type": "tool_result", "tool_use_id": "toolu_01", "content": "Started job 12. The tests are still running.", "status": "running" }
] }
```

The call then stays open, and the application owes another `tool_result` for it once the work is done. The wait tool must be declared in `tools`. Models older than Claude Opus 4.8 respond to a running result with a 400 error.